Priya is a first-year law student with three weeks until her Contracts final. A classmate gave her four old exams written by the same professor, and she wants to know where to put her review time. The exam-forecast skill in the law-student plugin of Anthropic's claude-for-legal GitHub repository is built for this. It analyzes past exams from the same professor to surface patterns: subject weighting, recurring issue-spot traps, favored hypo types (the hypothetical fact scenarios a professor likes to use) and the mix of policy and doctrine questions. It then forecasts likely emphases for the upcoming exam.

Priya invokes it with the class name and shares the past exams or gives paths to them:

```
/law-student:exam-forecast Contracts
```

The argument hint for the skill reads `[class name, with past exams shared or paths to them]`.